**Chatty question, sorry! My retry loop sleeps and tries again on any error that starts with `scan_`. It sometimes spins until timeout. What am I missing?**

The two scan codes in the Claude Enterprise Plugins API call for different handling, and their statuses differ as well.

`scan_pending` arrives with 409. The version's `content_scan` still reads `processing`, which is temporary, so retrying once the scan finishes is right.

`scan_failed` arrives with 400. The version's content scan blocks it, so it can't be served to members. This isn't the waiting case, and it's the likely cause of your timeouts. Exit the loop on this code. One option is to choose another version to serve.

Match the full value of `error.details.error_code` instead of the prefix.